# Four exercises on turn-scoped reminders in Claude tool loops

These problems concern the Claude Messages API's turn-scoped system message: `role: "system"` with `clear_at: "next_user_message"`, a beta feature enabled by `mid-conversation-system-clear-at-2026-08-21`. It renders (the model gets its text) until a later user message exists, after which it is cleared.

**1.** Claude calls two client tools in one turn. Your code sends a user message with result A, then a reminder, then a user message with result B. What happens?

*Answer:* The API returns a 400 error, because a `user` message cannot directly follow the system message, cleared or not; an `assistant` turn must sit between them. Send both results in one user message and put the reminder after it.

**2.** A reminder ends the array. The response stops with `pause_turn`, and you continue the turn. Does the reminder render?

*Answer:* Yes. Neither a paused assistant turn nor a server-side tool loop introduces a user message. A client-side loop differs: its `tool_result` message counts as a user message and clears the reminder, so you append a new copy after each one. Claude Sonnet 5.5 might ignore a reminder that follows every tool result, so send them less often on that model.

**3.** Twenty cleared reminders sit in `messages`. How many input tokens do they add?

*Answer:* None, both in the response's usage and in a token count. Only messages that still render are counted.

**4.** The order is user turn U1 (with a `cache_control` breakpoint), reminder R, assistant turn A1. The next request appends user message U2. Is the cache lost when R clears?

*Answer:* No. The breakpoint on U1 still matches, as would any earlier one. With it on U1, A1 is the only existing turn that gets reprocessed.